Model constants, mount paths and the beta header are values a coding agent cannot look up, so Anthropic's "Ship Your First Managed Agent" workshop supplies them, along with exact call shapes, in comments on its stub functions. When asked for a part, the agent writes just that part's functions. It also makes a few small edits to earlier code where the comments call for them: adding the roster in `setup_agent()`, the memory resources in `start_session()` and the second skill. All of these stubs, which `raise NotImplementedError` until filled in, sit in four groups inside `agent.py`.